Remote Control, cloud sessions, voice mode, and claude.ai account connectors become unavailable in Claude Code under one shared condition, and the same condition puts all projects on the computer onto the company's model provider and settings. Terminal sessions and VS Code sessions are both covered. That condition is being signed in from Claude Code to an organization managed in the Enterprise Admin Console.